The incident lifecycle in the ONCALL.md template of Anthropic's On-Call Kit has four states. `active` and `stale` form the open pair, while `mitigated` and `resolved` form the closed pair. A `mitigated` incident has its fix in and is still being watched, a `resolved` incident is done, and the policy says to keep the two distinct. An incident is `stale` when it looks abandoned, either fixed but never closed or genuinely dropped. The template describes `stale` as a nobody's-watching alarm, not a closure.